"The rules written beforehand" names the part of the report where a measured latency search on a Claude API workload sets out the decision rules it wrote down in advance. Two money figures sit alongside those rules: the budget approved for measuring and the amount that was spent. This heading is an addition to the usual latency-optimization report skeleton, as is "combinations by configurations", and it belongs to searches that weigh many changes against each other on an eval.